**How do I get an archived Cowork project back? Our company runs Claude Desktop with its own model provider.**

Go to the Projects page, open the **Archived** tab, and choose **Unarchive**. In a deployment like yours, where the organization uses its own model provider, archiving preserves the project's name, instructions, links and memory, so they return with it. Without that kind of deployment, archiving deletes them. One limit applies if your organization has turned on the project coordinator: you can read an archived project's chats and tasks, but you can't continue them until you unarchive the project. That restriction also covers projects that you archived in an earlier version of the app.